Is a fixed token budget for Claude's reasoning the current way to configure thinking in the Claude API? It is not: that approach is deprecated and belongs to earlier Claude models. With adaptive thinking, as on Claude Opus 5.6 with `{"type": "adaptive"}`, the amount of reasoning follows the request instead. The deprecated fixed-budget form goes by the name extended thinking.